Marcus, a systems administrator at a publishing house, notices that new hires keep signing in to the desktop app with personal Claude.ai accounts. He wants that option turned off and assumed that the Admin Console would be the place to do it.

In Claude Desktop on 3P (third-party deployments), the setting named "Disable Claude.ai sign-in" is the managed-configuration key `disableDeploymentModeChooser`. It is a Capabilities key that carries no Admin Console badge, the mark showing that a key also works with that kind of deployment. Two neighbouring Capabilities keys lack the badge too: `deploymentMode` ("Deployment mode") and `requireCoworkFullVmSandbox` ("Require full VM sandbox").

Marcus therefore plans on the standard routes. Unless a label in a key's entry says otherwise, it can be set in an MDM (mobile device management) profile or the local configuration file, or returned from a bootstrap server.